A startup's product-catalog cleaner pastes batch after batch of listings into a single conversation with Claude Haiku 5.5 and never shortens the history. Caching is already on, and the founders ask what else would bring down the cost of a session.

Compaction at a token threshold on the Messages API summarizes the conversation when the prompt reaches a chosen trigger size, and a lower trigger saved a lot in Anthropic's measurement. Each session had 45 requests, a 5,000-token system prompt, 10,000 filler tokens per user turn, one-word replies, and the 5-minute cache. At list prices, a session cost $0.729 USD with no compaction, $0.272 USD at the default 150,000-token trigger, $0.082 USD at 90,000, and $0.075 USD at 50,000. Setting 90,000 captured nearly all of the measured saving. Summaries were short in this test because the text was filler.